An online shop's developer sees ClaudeBot, the Anthropic robot that collects web content for possible model training, in his access logs. He has no objection to the visits and only wants less activity from it. His current workaround is to add a full block during busy sales and remove it afterward.

A better fit is Crawl-delay, an extension to robots.txt (the file in which a site gives rules to crawlers). The extension is non-standard, but Anthropic supports it as the way to limit crawling without shutting a bot out, and respects it where appropriate. The entry takes two lines, the bot's name followed by the delay:

```
User-agent: ClaudeBot
Crawl-delay: 1
```

This differs from `Disallow: /`, which bars the bot from the whole website. For ClaudeBot, such a restriction signals that future materials should be excluded from training datasets.